To ask a user for their name during an MCP (Model Context Protocol) task, the server in SEP-2663's example flow (Tasks Extension, created 2026-04-27, Final; the current specification takes precedence) builds a request with a `method` and `params`:

```json
{
  "method": "elicitation/create",
  "params": {
    "mode": "form",
    "message": "Please enter your name.",
    "requestedSchema": {
      "type": "object",
      "properties": { "name": { "type": "string" } },
      "required": ["name"]
    }
  }
}
```

It stores this request under a key, here `"name"`, in an object rather than an array. That keyed object is `inputRequests`, returned in the `tasks/get` response.